**Why a connector tool offers only Needs approval and Blocked**

If a member with the "Custom" role in a Claude Enterprise organization can pick only Needs approval or Blocked for a connector tool, one of two layers is holding the tool back. The organization-wide tool policy may say "Always ask" even though the member's custom roles grant "Always allow." Or the policy may say "Always allow" while the most permissive role grant reaches only "Always ask." Either mismatch resolves to the stricter value, so the member's effective ceiling for that tool is "Always ask."